An assumption about a Claude model's defaults can go stale with a new release, and the same is true of which parameters a model accepts and which features reach Amazon Bedrock, Vertex AI or Microsoft Foundry. Suppose a cost review needs to know whether the deployed model takes the `effort` parameter, and at what levels. The reviewer should read the answer from up-to-date Claude Platform documentation or query the live Models API instead of relying on memory.